### `policy_attestations` on beta user profiles in the Anthropic PHP SDK

`policy_attestations` is a field on beta user profiles that version 1.18.0 of the Anthropic PHP SDK added on 2026-12-07. Reading it or writing it required the caller to pass this beta value:

```text
platform-efs-attestation-2026-11-05
```

Each value in the field was an object, or null to withdraw it. The eligibility list methods worked differently, because they sent that beta value themselves, so callers of those methods did not need to pass it.